**Passing on what a user typed while Claude was running tools**

Suppose a user types "skip the slow tests" while Claude is in the middle of a tool loop on the Claude API. The application holds those words until it builds the user message with the tool results, and puts them in before sending it. They go at the end, following the final `tool_result`, as a text block. This ordinarily works, but not when the turn used programmatic tool calling or has a server tool still awaiting its result. Such a message may contain nothing except `tool_result` blocks.